Cloud sessions is the current name of the feature previously known as Claude Code on the web, which runs Claude's coding tasks on Anthropic-managed cloud infrastructure. In an update dated September 23, 2026, added to the original announcement, Anthropic said that cloud sessions were generally available for Pro, Max, Ultra and Team users. Enterprise users were included on a condition: they needed premium seats or Chat + Claude Code seats.